**One setting to delete from an agent's `model` object**

Pointing an agent at `claude-fable-5-2` involves looking at the rest of its `model` object too. If fast mode was requested there, take that request out during the move. Fast mode support for Claude Fable 5.2 in Messages API requests is no reason to leave it in. The setting to remove is `speed: "fast"`, and the instruction covers agents in Claude Managed Agents.